A command can run with a Linked billing customer's OAuth access token in `ANTHROPIC_AUTH_TOKEN` and still never send that token to the Claude API. The cause is an `ANTHROPIC_API_KEY` value present in the same process. Two clients substitute the key for the token in this situation: the `ant` CLI, and any Anthropic SDK client that reads its token from `ANTHROPIC_AUTH_TOKEN`. Linked billing belongs to Claude Platform OAuth, which is in beta, and it gives every linked customer a token that bills that customer alone.